`modernize-transform`, from Anthropic's Code Modernization plugin, has Claude read the module's source, the rules in `BUSINESS_RULES.md` that reference it, and any verdicts on those rules in `analysis/$system/RULE_REVIEWS.json`. A rule marked `wrong` is not pinned as the oracle, the reference for correct behavior. Claude uses the reviewer's note for what is right and asks if the note does not say. A P0 rule marked `discuss` is a question to settle at the plan gate, before any code is written.